**`503` with `x-should-retry: true` for concurrent installation settings**

`503` together with `x-should-retry: true` is a response that the Claude Enterprise Plugins API can give when several installation-setting writes for the same plugin arrive at once. An installation setting controls who can use an organization-owned plugin. The refusal is separate from the rate limits. A write refused this way is safe to send again after a second or two, and sending a plugin's writes one at a time is the recommended pattern.